**I stored credentials in a Managed Agents vault. How does a session get to use them? And are vaults only for MCP logins?**

Pass the vault's ID in `vault_ids` on the CreateSession request. The field is an optional array in Claude Managed Agents (beta), and the IDs look like `vlt_abc123`:

```json
{
  "agent": "agent_abc123",
  "environment_id": "env_abc123",
  "vault_ids": ["vlt_abc123"]
}
```

Vault credentials reach further than MCP. They cover authentication for MCP servers and also environment variables. The attachment is made in the session body, while the MCP servers themselves are declared on the agent in `mcp_servers`.